The LinkSquares plugin brings two capabilities into Claude: contract lifecycle management and contract intelligence. With it, according to the plugin's Claude marketplace listing, users can create agreements, manage legal requests, search their contract repository, and take action on legal work. The listing adds that this happens "without switching applications," meaning the user stays in Claude for these four kinds of work.